The volunteer lead at an animal shelter dreads generic drafts. She has rewritten enough boilerplate handbooks to know that fixing a vague document can take as long as writing one.

When asking Claude for a volunteer management system, she can borrow two habits from Claude Academy's example prompt. First, it states program specifics: volunteers range from college students to retirees, most commit 2-4 hours per week, every role requires a background check, training is role-specific, and the program serves 200 students across 3 schools. Second, it sets the standard for the output. It asks Claude for clear formatting, a warm but professional tone, and documents "detailed enough to use immediately without extensive revision." The shelter lead would swap in her own facts about who volunteers, how long they commit, what screening and training apply and how large the program is, then close with the same instructions on format, tone and readiness.